**Reference Catalog: Ten Partner Products on Claude Marketplace**

The "Agents and products" page of Claude Marketplace lists Claude-powered software from Anthropic's partners. The entries below summarize how each product's own listing describes it.

- **Chainguard** secures the software supply chain and calls itself "the trusted source for open source, built for engineers and AI agents."
- **Checkmarx** offers Claude-powered agents for security and engineering teams that find, prioritize, and fix vulnerabilities faster.
- **CrowdStrike Charlotte AI** aims to "accelerate outcomes with autonomous intelligence fueled by world-class expertise."
- **Cyera** secures a customer's agents "from the data layer up."
- **Doppel** is an agentic social engineering defense platform meant to stop phishing against people and AI agents before it becomes a breach.
- **Rubrik Code Guardian** finds the attack paths in code that matter so that those can be fixed first.
- **Runlayer** discovers, secures, and manages AI clients across an enterprise.
- **Tanium Cloud** provides "real-time visibility and control across every endpoint."
- **Tenable Hexa AI** automates complex security workflows and turns exposure intelligence into continuous action.
- **Tines 3B** is for building, deploying, and operationalizing AI software securely, with enterprise-wide visibility and control.

Several listings name AI agents directly. Chainguard presents them as an audience for its open source, Doppel treats them as phishing targets alongside people, and Cyera describes securing them.